Members of Fatima's study group find the bot's long username tedious to type on their phones. They would like to begin a message with "hey claude" and have it answer. Fatima runs the bot through the Telegram plugin for Claude Code.

The key she needs is `mentionPatterns` in `~/.claude/channels/telegram/access.json`. It is an array of regular expressions (text-matching patterns) that count as a mention of the bot:

```jsonc
"mentionPatterns": ["^hey claude\\b"]
```

The patterns are case-insensitive, so "Hey Claude" and "hey claude" both match. In groups with `requireMention: true`, a match against any pattern is a trigger, alongside an `@botusername` mention or a reply to the bot. Telegram's default privacy mode delivers only @mentions and replies to a bot, and it can be disabled by sending `/setprivacy` to @BotFather. Patterns can also be set by command:

```
/telegram:access set mentionPatterns '["^hey claude\\b", "\\bassistant\\b"]'
```